One message is enough to hand Claude a format, a tone and an example for a recurring task. For a weekly update, a user could send: "Create a skill for my weekly team update. The format: three sections, wins, blockers, and priorities, each with at most three bullets. The tone: direct and factual, written for my manager to skim. Here's an example of an update that worked well: [paste one you were happy with]." With the details changed to fit another task, the same pattern describes any Claude Skill for Claude to build.